**Proposal: a specialists-only support triage agent for a Go service**

*Goal.* Replace one agent that holds every tool with a lead agent and two specialists on Claude Managed Agents (beta, header `managed-agents-2026-04-01`), using the Go SDK.

*Pattern.* This is specialization: work is routed to agents with domain-focused system prompts and tools. One specialist handles security reports and the other handles documentation questions. The few hardest tickets call for escalation, meaning a more capable agent or model is consulted on a subset of complex subtasks. A model is consulted by giving the session an advisor.

*Constraint.* The lead should delegate only to the two specialists. Inline agents, which are unsaved agents defined at delegation time, must be switched off under `subagents`:

```json
{
  "multiagent": {
    "type": "multiagent_20261001",
    "subagents": {
      "type": "enabled",
      "inline_agents": { "type": "disabled" },
      "predefined_agents": [
        "agent_01J8XkN5uT3vHpLqRfWdY2",
        "agent_01Lm4cV8yQ2tNs7XbKdR5h"
      ]
    }
  }
}
```

The same switch exists under `workflows`, the setting for background programs that run many agents, and the JSON above leaves it unchanged.

*Naming in Go.* The JSON fields `multiagent`, `subagents`, `workflows` and `predefined_agents` appear as `Multiagent`, `Subagents`, `Workflows` and `PredefinedAgents`. C# uses those spellings too. A Java or PHP client writes the list as `predefinedAgents`.

*Risks.*

- A setting with inline agents disabled and an empty `predefined_agents` list is rejected with a 400 error. An update that removes both specialists while inline agents stay off would fail, because the server checks the settings as they stand after the update.
- Disabling inline agents under `workflows` later requires at least one agent in that setting's own list.
- Amazon Bedrock offers neither the `multiagent_20261001` type nor advisor models.